The totals block is the part of the payroll-prep skill's run sheet, in Anthropic's Small Business plugin, that sums up a whole payroll run for the owner. Its template opens with the pay period and the pay date. Next come the number of people and the regular, overtime and PTO hours. The money lines follow: gross wages, employer taxes and total cash. It closes with the prior period's amount, shown with the percentage change, and the number of open flags, which are unresolved warnings on individual pay lines.